**Overriding rate limits for one workspace**

Rate-limit overrides in a workspace are set or cleared one rate-limit group at a time in the Claude API beta. Both actions, setting and clearing, go through the operation named Set Workspace Rate Limits:

```
POST /v1/organizations/workspaces/{workspace_id}/rate_limits/{rate_limit_id}
```

To read which rate limits a workspace has, drop the last path segment and use `GET`, which is List Workspace Rate Limits:

```
GET /v1/organizations/workspaces/{workspace_id}/rate_limits
```